On launch day for a wedding-planning platform's cost dashboard, the first request for Claude spend by `venue_region` returns `400`. The developer has already rewritten the request twice without effect.

The cause may be setup rather than code. The dashboard groups by project tag in the Usage and Cost Analytics API, a beta report under the header `analytics-usage-cost-2026-08-24`. Two setup problems lead to this error:

1. **No access.** The organization doesn't have access to project tags. The support article "Track spend by cost code with project tags" says who has access.
2. **Unknown tag key.** The request groups by a tag key that the organization hasn't created. Compare the key with the tag's name on the tags page in claude.ai, at https://claude.ai/admin-settings/tags.

If `venue_region` isn't on that page, the request needs the key of a tag that the organization did create.